**Q: Is it true that `build-agent` is supposed to talk you out of building a skill sometimes?**

Yes, in two situations. The `build-agent` skill in Anthropic's Small Business plugin tells Claude to say plainly when a task shouldn't become a new skill. One case is that a shipped skill may already cover it:

```
This is close to what `invoice-chase` already does. Want me to look at whether
it covers your case before we build something new?
```

The other is that the task varies too much to automate. The owner would still review each instance, which is most of the work, so a checklist may serve better. The skill's capture guide reasons that an unnecessary skill costs the owner trust when it fails, and that it clutters the plugin's router, which picks the skill for a plain-English request, for every future request.